Hannah, a site reliability engineer, inspects a colleague's agent deployment before launch and notices that several containers run as root. She asks whether someone misconfigured them.

Nobody did. The deployment comes from the Kubernetes hosting tier for the Claude Agent SDK in Anthropic's claude-cookbooks repository, and its supporting services are not hardened. The gateway (which creates and routes to agent pods), Redis (which stores the session-to-pod mapping) and nginx (configured in the `egress-proxy/` directory) all run as their stock images' default root users. The README explains the choice: "The hardening budget went to the agent pods, which are the ones running model-driven code".

The example leaves the remaining work to whoever deploys it, advising them to "lock down the rest to your org's baseline before production." Hannah's launch checklist therefore gains three items: bring the gateway, Redis and nginx up to her company's container standard.